# Worked example: opening inbound ports for monitoring

An operator runs Claude Code's self-hosted Agent Proxy (public beta) on a Linux VM, with self-hosted runners on other VMs sending their traffic through it and an orchestrator that handles on-demand runners. She wants monitoring on all three, has left `--health-port` unset, and scrapes session metrics from runners at capacity 1.

She writes these inbound rules:

| Machine | Port | Allowed from |
| :- | :- | :- |
| Runner | 8080 (health) | Probes and monitoring |
| Runner | 9464 (session metrics) | Monitoring |
| Orchestrator | 8080 (health) | Probes and monitoring |
| Proxy | 8081 (health listener) | Monitoring, probes, load balancer health checks |
| Proxy | 8443 (listener) | Runners' network |

The two 8080 rows hold because she kept the default. Had she passed `--health-port` to a runner or the orchestrator, its row would name that port instead.

The 8081 row needs one more step. The proxy's health listener is optional, and for monitoring or probes to reach it she sets the `SELF_HOSTED_AGENT_PROXY_HEALTH_ADDR` environment variable to `:8081`.

For the listener she keeps 8443, the port used in the examples, though the port is hers to set. With a TLS terminator in front of the proxy, the terminator could be the allowed origin.

SSH comes last. She allows it to the proxy VM only from the network she connects from, and does the same for runner VMs where she needs it. All remaining inbound traffic is blocked on each machine, and on the proxy she applies that block to IPv4 and IPv6 alike. For the orchestrator's outbound side, she keeps the Anthropic API on port 443, DNS, and what her platform needs to start runners.